**Q: My skills analytics call stops at 100 rows. Do I just send `page=2`?**

No, `page` isn't a page number. On the Claude API's `GET /v1/organizations/analytics/skills` (Claude Enterprise plan, `read:analytics` scope), `page` is an opaque cursor: you copy the value of the `next_page` field from the previous response and send it unchanged, without parsing or constructing it. You are seeing 100 rows because that is the default for `limit`, which accepts 1 to 1000 results per page.

```http
GET /v1/organizations/analytics/skills?date=2026-03-10&limit=1000
GET /v1/organizations/analytics/skills?date=2026-03-10&limit=1000&page={next_page}
```

In the second request, `{next_page}` stands for the cursor that the first response returned.